Information that holds only for a limited time gives the author of an Agent Skill two choices. The default is to omit it from the instructions that Claude reads. If the author wants to keep it, it can't stay mixed in with the rest of the Skill's content and has to move to a dedicated place. The core quality part of the checklist for effective Skills accepts exactly one such place: a section for "old patterns."